The fictional Acme Insurance manual, stored as sample data at `cost_optimization/assets/policy_manual.md` in anthropics/claude-cookbooks, devotes its Section 2 to claim intake and documentation. There it lists the additional documents needed for each claim type, including third-party liability, uninsured/underinsured motorist (UM/UIM), personal injury protection (PIP), rental and glass. After those lists come two sets of standards: one for recorded statements, which the manual assigns to the adjuster on the claim, and one for the sworn Proof of Loss form. These requirements are made up for the sample.